**Q: Could someone sketch the first few lines of a reconnect for Claude Managed Agents using the C# SDK?**

Open the new stream first, then fetch the status, then the history:

```csharp
var events = client.Beta.Sessions.Events;

using var stream = await events.WithRawResponse.StreamStreaming(session.ID);
var status = (await client.Beta.Sessions.Retrieve(session.ID)).Status;
await foreach (var past in (await events.List(session.ID)).Paginate())
{
    // Switch on past.Value, as you do for stream events.
}
```

Go through `WithRawResponse`, because plain `StreamStreaming` doesn't connect until you begin reading it, and a stream delivers only later events. History items have the same `.Value` types as stream events, so a case such as `BetaManagedAgentsAgentCustomToolUseEvent` matches in both places. The original message is not sent again.